**Turning a container stop signal into an orderly exit**

Two cleanup jobs remain when a self-hosted Claude Managed Agents (beta) sandbox is stopped: changed memory files must be uploaded, and the memory store directories removed. A Python worker gets to do both when the stop signal cancels its task. Register `task.cancel` on the running event loop for `SIGINT` and `SIGTERM`, and await the task inside `contextlib.suppress(asyncio.CancelledError)`:

```python
from anthropic.lib.environments import EnvironmentWorker

worker = EnvironmentWorker(client, workdir="/workspace")
task = asyncio.create_task(worker.handle_item())
loop = asyncio.get_running_loop()
for signum in (signal.SIGINT, signal.SIGTERM):
    loop.add_signal_handler(signum, task.cancel)
with contextlib.suppress(asyncio.CancelledError):
    await task
```

These lines belong in an async function where `client` is an `AsyncAnthropic()` instance. The task being canceled is `EnvironmentWorker.handle_item()`.